# Checklist before starting a round of eval hill-climbing

Use this list when improving a Claude-powered app against a fixed eval in repeated rounds. Every round follows the same order: analyze, apply, run, record. The *train* split is the set of cases whose transcripts may be studied, and the *test* split is held out.

**Fixed rules, true in every round**

- [ ] Only train transcripts are read.
- [ ] The eval set and the budget are as the user approved them. Changing either one requires going back to the user.

**Choosing the change**

- [ ] If the user named a specific fix, or the last result points straight at one, write `vN/change.md` directly and skip the analyzer.
- [ ] If the next step is unclear, spawn one fresh analyzer subagent with the Claude Code Task tool. A new one each round keeps transcript content from piling up in the outer session's context.

**Before launching the run**

- [ ] Compare the environment with the fingerprint recorded alongside the baseline, which is the run of the unmodified app. The fingerprint covers the repo commit, lockfile hash, local patches or stubs, disabled tools and model id.
- [ ] If the fingerprint differs, take a new baseline. The comparison with the old one is broken whichever way the score goes.
- [ ] If time or an environment change separates this round from the baseline, schedule a no-change control: the app without the candidate change, scored alongside the candidate.

**Deciding whether to keep the change**

- [ ] Where a control was scored, gate against the control's number. The older baseline figure is stale, and identical code commonly drifts by a few points between measurement days.